Specifying summary content is the practice of telling Claude exactly which information a legal summary must include. It is the route to optimal results for two reasons. A given document has no single correct summary, and Claude can find it difficult to determine which details belong when it receives no clear direction. For a sublease agreement, the specification might name the parties, the property, the term and rent, the responsibilities, consent and notices, and special provisions.